**Q: A teammate mentioned "Claude Approvals" for our GitHub repo. Is that some kind of Claude Code setting? What does it do?**

Claude Approvals is a check on GitHub pull requests, and its job is to report who still has to approve. It appears on the pull request under the name **Claude Approvals**. The answer it gives comes from a policy file, `.claude/approvals.yml`, in which your team sets who has to approve a pull request. You turn the check on for a repository by committing that file in the repository's root on the default branch. From that point Claude Approvals can start billing, so the Claude organization needs usage credits to pay for the model runs that a policy starts.